A junior associate named Wes has an hour to cite-check a draft memo on a regulatory change, and the memo has more citations than he can trace in that time. He needs to know where to begin.

The memo came from the `regulatory-legal` plugin in Anthropic's claude-for-legal repository, which tiers its citations so that verification time goes where it matters. A citation retrieved through a connected research tool is tagged with its source and can be traced back. A citation that came from the model's knowledge or from web search carries one of these tags instead:

```
[verify]
[verify-pinpoint]
```

Anything marked this way should be checked against a primary source before anyone relies on it. Wes starts with those citations and treats them as unconfirmed until he has checked them.